**Q: Sales chats often go quiet for days. Did Vambe say anything about how Claude coped when a customer came back later?**

It did. Diego Chahuán, co-founder of Vambe, a Chilean startup that automates sales conversations in WhatsApp and Instagram, said that context retention, meaning keeping track of what was said earlier, "made a practical difference." In the Claude Platform case study he said: "Claude could pick up a conversation from three days ago and remember what was discussed, what prices were quoted, what objections came up. This meant fewer lost deals." This is Chahuán's account of Claude inside Vambe's platform, and he did not attach it to a particular version; Sonnet 3.5 and Claude Opus 4.5 are the models named in Vambe's story.